# Worked example: five threads, one missing rule

A Claude Code project is one ongoing conversation in which Claude starts a thread for each task you hand it and runs the threads in parallel. Projects are in public beta on Pro, Max, Ultra, Team, and Enterprise plans.

Suppose you ask a project to bring five services up to a new lint config, and Claude runs one thread per repository. You come back to find that three threads targeted the wrong branch and one stopped with "blocked". Results like these, where several threads assume something wrong, work around missing access or stall, usually trace back to a single gap in the project's setup. The individual tasks are rarely the problem.

**Step 1: find out which threads are sound.** Before you change anything, send this in the project conversation:

```
For every open thread, list what you asked it to do, what it assumed or couldn't reach, and what it's waiting on.
```

Claude reads each thread and replies in the conversation.

**Step 2: deal with the threads that started wrong.** Open each of the three from the **Threads** tab. Either tell it what to do instead, or mark it resolved from its menu. Resolving a thread does not clean up GitHub: the thread's branch and any pull request remain there until you delete them.

**Step 3: close the gap in one place.** The target branch was never stated, so add it to the project instructions, which every new thread starts with. A gap that concerns the environment gets fixed in the environment instead.

**Step 4: resend gradually.** Send one thread first. After that, send the rest of the work again as new threads.